**`user.interrupt` for ending unfinished turns**

The `user.interrupt` event closes a session's open tool calls. After unpausing an agent on a self-hosted Claude Managed Agents server, an administrator sends it by itself to each session that hasn't ended, including sessions of unpaused coordinators that use the agent. The agent can then still answer an earlier message and call tools. So wait a few seconds, read the session's status, and list its events with `order` (`Order` in C# and Go) set to `desc`, newest first.